Customer-managed encryption keys (CMEK) let an Anthropic organization use an encryption key that it creates itself. With Azure Key Vault, the setup has three parts. First, you create a key in your own vault. Second, you give Anthropic access to that key. Third, you put the key to use in Claude Platform or Claude Enterprise. The person who adds the key in Claude needs three values from the Azure side: the vault URI, the key name and the tenant ID.